The isolved People Cloud connector for Claude, which gives employees self-service access to their own isolved HR data, lists four tools on its Claude marketplace page:

- `get_time_off_requests`
- `get_time_off_summary`
- `cancel_time_off_request`
- `submit_time_off_request`

All four names refer to time off. Two begin with `get_`, one begins with `cancel_` and one begins with `submit_`. The listing notes that capabilities vary with the organization's isolved configuration and enabled services.